**Too many distinct Plugin entries (Claude Tag API, beta)**

When an update sent to the beta Claude Tag organization API adds an entry and would push the list past the allowed number of distinct entries, the request fails with a 400 status. No list of offending identifiers comes back in the details; the object carries only the code itself. That object is `BetaPluginLimitExceededErrorDetails`, and the code to match on is `plugin_limit_exceeded`.

```
error_code: "plugin_limit_exceeded"
details: BetaPluginLimitExceededErrorDetails
```